**Where do I click to make an existing Claude Code scheduled task run on GitHub events?**

For a cloud scheduled task (formerly a routine, in research preview), the setting is in the web edit dialog:

1. Go to claude.ai/code/routines and click the task.
2. Open the menu beside its name and choose **Edit**, which brings up the **Edit scheduled task** dialog.
3. Click **+** in the **Trigger** row and pick **GitHub event**.
4. Change the repository if you need to, choose an event, and add filters if you want any.
5. Click **Save changes** at the bottom of the dialog, which applies the trigger.

The repository needs the Claude GitHub App, and the web UI prompts you to install it when it's absent.